A product manager at a logistics company has an idea for a new checkout sequence, but the designers and engineers are booked for weeks. She wants to show the idea working, not just describe it in a document.

Holly Li, product manager for Figma Make, reported doing this herself in Anthropic's case study on Figma. "I prototyped a new product flow with Figma Make in five minutes," she said. "Before, that would have been literally impossible for me to do alone as a product manager without design and engineering support." Figma Make is the Claude-powered Figma product that turns a typed prompt, or a mockup copied from Figma Design, into an interactive prototype or app. The five-minute figure is Li's own experience with one product flow, offered as an example of the speed the tool allowed her.